A call center's staff work on hosted Windows desktops grouped in three pools, one of which resets whenever a user signs out. Administrator Samir plans to roll out Claude Desktop on third-party (3P) and has tested it only on his physical laptop.

That test says little about the hosted desktops. On virtual desktop infrastructure, Windows itself runs in a virtual machine. Claude Desktop runs its own virtual machine for tasks, and it starts only where the hosting platform exposes nested virtualization to the virtual machine that runs Windows.

Samir should run the readiness check, a standalone program that confirms whether a device can run Claude's virtual machine, on one desktop in each of the three pools. For the pool whose desktops reset when users sign out, he also needs to keep each user's Windows profile.